Kwame is recording a tutorial series and wants every episode filmed on the same build of Claude Code. He asked the native installer for version 2.1.89 on his Linux machine, watched it finish, and now wants proof that he got that build and not a newer one before he hits record.

The check is `claude --version`. After you install a specific version number with the Claude Code native installer, this command prints the exact version you passed. His sequence looks like this:

```bash
curl -fsSL https://claude.ai/install.sh | bash -s 2.1.89
```

Once the installer finishes, he opens a new terminal window and runs:

```bash
claude --version
```

The expected output is `2.1.89 (Claude Code)`. The same confirmation works after installing a specific version from Windows PowerShell or Windows CMD, where the printed number should likewise match the one handed to the installer.